The component list that Jonas keeps for his company's accounting software was last updated weeks ago. He suspects that some screens have since wandered from it, and he wonders whether a list that may be stale is worth giving to Claude.

It belongs in the working folder. For a pattern consistency audit in Claude Cowork, Claude reads from a folder the user points it at, finds surfaces that already solve a design problem, and recommends a pattern to reuse. When Jonas puts his reference list there, for example a file named `component-inventory.md`, Claude starts from that component list and then checks the live product for what has drifted. The list gives the audit its starting point, and the check against the product covers the gap he was worried about.